**So I chopped my long job into multiple calls to fit the Claude app's limit. When Claude calls my MCP tool a second time, what's it supposed to do, run the whole thing again?**

No, it should skip finished work and pick up where it stopped. Suppose `install_on_tablets` updates 12 tablets at about a minute each, and its first call returned "Three of 12 tablets have the new version. Call this tool again to continue." The second call should leave those three alone and move on to the tablets still waiting.

A tool that started over each time would repeat the same early work. On the web and desktop, the Claude app gives each call to a remote MCP server four minutes in total, so every call needs to advance the job and return before that time is up.